`m_isRecording` is the boolean member that tracks recording state in `RecordingManager`, the class from the Windows Zoom Video SDK cloud recording example in the partner-built Zoom plugin in Anthropic's `knowledge-work-plugins` repository. It becomes true only when the `RecordingStatus_Start` status arrives, not when `startCloudRecording()` returns success:

```cpp
case RecordingStatus_Start:
    std::cout << "Recording started" << std::endl;
    m_isRecording = true;
    break;
```

It is set to false after a successful `stopCloudRecording()`, and also on `RecordingStatus_Stop` or `RecordingStatus_DiskFull`.